`Session <id> was stopped while the respawn was in flight` appears in Claude Code after you open a background session whose process wasn't running. Claude Code began restarting it, and during that restart a different Claude Code process stopped it, for example `claude stop` run in another terminal. The session stays stopped. If the stop wasn't yours, open the row again in agent view or restart it from the shell:

```bash
claude respawn <id>
```

If you issued the stop yourself, no further action is needed.